**Planning ahead: where would I hear about a transparency log key change for Access Transparency, and must years of events be re-verified afterward?**

Watch the published key fingerprints. Anthropic announces a planned rotation there at least 30 days ahead, with the switch date, what changes on that date, and when to upgrade `axt-verify`, its open-source verifier.

No bulk re-verification is needed. Every checkpoint (the log's signed Merkle tree commitment) covers the whole history, so two checks are enough. Verify one checkpoint signed by the new key, then verify a consistency proof leading to it from the checkpoint you saved earlier. Together those two results cover every earlier entry. The transparency log is in beta, so its endpoints and response shapes can still change.